On Linux and WSL2, the sandbox runtime (`@anthropic-ai/sandbox-runtime`, a beta research preview) applies a write grant only when the path already exists, and a restart can clear `/tmp`. Create `~/.claude`, `~/.claude.json`, and the directory for runtime files before starting Claude Code for the first time, and again after every restart:

```bash
mkdir -p ~/.claude "${CLAUDE_CODE_TMPDIR:-/tmp/claude}" && { [ -f ~/.claude.json ] || echo '{}' > ~/.claude.json; }
```